A paralegal helping to open a new client engagement wonders what the resulting record will contain. In the corporate-legal plugin of Anthropic's claude-for-legal repository, the matter-workspace skill writes a file named `matter.md` from a fixed template.

The file begins with a work-product header, which follows the plugin config's `## Outputs` and differs by role, as set under `## Who's using this` in the practice-level CLAUDE.md. After the title come four fields:

```markdown
**Slug:** [slug]
**Opened:** [YYYY-MM-DD]
**Status:** active
**Confidentiality:** [standard / heightened / clean-team]
```

The slug is the matter's short name. Six sections follow: Parties (client and counterparty), Matter type, Key facts, Matter-specific overrides, Related matters and Notes on confidentiality. Key facts runs 2–5 sentences on what the matter is about, who the stakeholders are, what's at stake and what makes it different from the default playbook.